Expecting a slow job on a legacy MCP server to return at once with an ID, a release manager started writing a shell loop to check on it every few seconds.

With `mcpdo`, the experimental MCP Inspector connection client, that loop is unnecessary. A task-augmented call blocks until the task is done, and then the final result is printed:

```bash
mcpdo @my-server tools/call --task start_job size:=large
```

The job may pause in the `input_required` state to ask him something. `mcpdo` treats that question as an ordinary elicitation, meaning a question from the server in the middle of a call. At an interactive terminal he is prompted inline. With `--format json` or without a TTY, the command returns `elicitationPending` and an `elicitationId`, which he answers with `mcpdo elicitation/respond`. The `--task` flag itself matters only on legacy connections.